**I moved to Linux on Wayland. The global shortcut that pops up Claude is unreliable for me, and I can't find computer use. Did I break my install?**

Not necessarily, since both features have current limitations in Claude Desktop on Linux (beta). Computer use isn't available on Linux, so there is nothing to find. The global hotkey is called Quick Entry, and its behavior depends on your display system. Quick Entry works on X11. On native Wayland, it relies on your desktop's GlobalShortcuts portal, so your desktop's support for that portal is the thing to check.